Anthropic caps the number of iterations in the internal loop that runs server-executed tools, such as web search and code execution, during a Claude API request. A task that needs more rounds than the cap allows comes back unfinished. An application can detect this case by reading the response's `stop_reason` field: where `"end_turn"` would otherwise appear, it finds `"pause_turn"`, the marker of a paused turn with work still left to do.